Tom, a retired teacher, likes the idea of an assistant ordering birdseed and printer ink for him. What holds him back is the thought of mentioning something in passing and later discovering it was bought without his say.

Claude Duet, a research preview for Pro and Max plans in the US, is designed to ask before each purchase it makes with Shop Pay, Shopify's wallet. It doesn't buy something without asking, and the approval is requested for every purchase.

In practice, Tom says what he needs, and Claude Duet finds the item and asks him to approve it. He clicks "Review in Shop Pay" and approves the purchase there. After that, Claude Duet pays, using a one-time card scoped to the amount he approved. Shop Pay works this way only in Claude Duet; it isn't in Claude, Cowork, or Claude Code for now.